**Update Bundle Domain (Claude Tag API, beta)**

Update Bundle Domain changes a Bundle Domain, which is an entry by which a Claude Tag Bundle allows or blocks requests to hosts.

```
POST /v1/organizations/claude_tag/bundles/{bundle_id}/domains/{domain_id}
```

The Bundle Domain keeps its identifier after the change. Any field left out of the request is unchanged, and the same holds for fields inside `match`. One case needs more: a request that changes `action` must also send `ports`, `methods`, and `path_patterns`.